Screen Browser is a plugin listed in the Claude marketplace on claude.com, at https://claude.com/marketplace/plugins/screen-browser. It records videos of a web app and gives them an AI voiceover. The listing's summary names three kinds of video: demos, tutorials and promos. An "Add to Claude" link appears on the listing page, above a "What's included" list of the plugin's parts.